Private ranges such as `10.0.0.0/8` do not belong on an IP allowlist. For each covered request to a Claude Platform or Claude Enterprise organization, Anthropic compares the request's public IP address with the list, so the list is for public addresses only. The right values to enter are the addresses that your traffic leaves your network from. IP allowlisting is in beta, and its settings and behavior can change during that period.